Changing a Claude Managed Agents agent through Terraform, for example by rewriting its system prompt or adjusting its tools, publishes a new server-side version each time. A developer who wants to pin to a particular version needs a value to refer to. With the beta Anthropic Terraform provider, the `anthropic_beta_agent` resource exports that value as `version`.